GitLab users got merge request URL support in two parts of Claude Code with version 2.1.233, released on August 14, 2026. One of them shows each merge request as `!N`, with the number after an exclamation mark; that is the `claude agents` view. The other place that began accepting these URLs was the `--worktree` flag.